# How to triage a Claude Messages API error by status and code

An error from the Claude Messages API has an HTTP status, and the errors below also have an `error_code` that states the specific cause. Several codes share a status, so read both. These steps use four codes as cases.

1. **On a 404, check for `thread_not_found`.** This concerns Threads, the conversations that a request continues through `previous_message_id`. The API found no usable Thread state for the value given. Start a new Thread by replaying the full conversation with:

   ```
   thread: {"type": "create"}
   ```

2. **On a 429, check for `schema_compilation_rate_limit_exceeded`.** The JSON schemas in the request can't be compiled now. The usual reason is that the organization has hit its schema compilation limit. Read the `retry-after` header and send the request again after the time it gives.

3. **On a 400 with `tool_name_conflict`, compare tool names.** Look at the tools made available in `messages`. One of them takes a name that is already held by an available tool of another kind, or by an available tool of another MCP server.

4. **On a 400 with `tool_reference_unresolved`, follow the conversation in order.** Find the tool changes and MCP tool listings. One of them refers to a tool or an MCP server that is not defined at that position in the conversation.

For both tool errors and for the other two cases, the `details` object repeats the same `error_code` value.